**Docker and Singularity compared in the nextflow-development installation guide**

The nextflow-development skill in Anthropic's bio-research plugin describes two container tools to set up alongside Nextflow. Docker has instructions for Linux and macOS, and Singularity is the option labeled for HPC (high-performance computing) systems.

*How each is obtained.* On Linux, Docker comes from the `docker.io` package through `sudo apt-get update && sudo apt-get install docker.io`. A macOS user instead downloads Docker Desktop from https://docker.com/products/docker-desktop. Singularity has two command-line routes, one for Ubuntu/Debian and one through conda:

```bash
# Ubuntu/Debian
sudo apt-get install singularity-container

# Or via conda
conda install -c conda-forge singularity
```

*What is configured afterward.* The follow-up work for Docker on Linux concerns the service and the user's group membership. The guide enables and starts the service, then adds the current user to the `docker` group, after which the user must log out and back in:

```bash
sudo systemctl enable --now docker
sudo usermod -aG docker $USER
```

For Singularity, the follow-up work concerns a cache directory. The environment variable NXF_SINGULARITY_CACHEDIR names its location; the guide sets the variable, creates the directory, and appends the export line to `~/.bashrc`:

```bash
export NXF_SINGULARITY_CACHEDIR="$HOME/.singularity/cache"
mkdir -p $NXF_SINGULARITY_CACHEDIR
echo 'export NXF_SINGULARITY_CACHEDIR="$HOME/.singularity/cache"' >> ~/.bashrc
```

*How each is checked.* The Docker instructions end with a test of their own, `docker run hello-world`, placed after both the Linux and the macOS steps. The Singularity instructions end with the cache configuration and list no equivalent test command.